After a site redesign, a web developer at a museum notices that ticket clicks seem to be counted twice, and an event that used to appear under one name now shows up under another. Nobody remembers whether the definitions were edited. The ga4-event-definition-drift skill, part of GA4 Skills by Automations.app on the Claude marketplace, targets these problems in Google Analytics 4 (GA4). Automations.app says that it diagnoses duplicate GA4 events, renamed events, and changes to registered custom dimensions and key-event definitions. It works from sanitized event-level aggregates and change evidence, so those are the materials the developer should gather: summarized event counts and a record of what was changed. The plugin's skills are read-only.